Replayed `mcp_tool_listing` blocks let later requests reuse an MCP server's tool list instead of asking the server again. A response starts with these blocks when the API fetched the lists, under the `mcp-client-2026-09-15` beta on the Claude API or Claude Models on Google Cloud (Anthropic managed). Reuse depends on sending the assistant message back just as it arrived, listings included. Each request that carries one of the blocks must also carry the beta header.